More customer data and decisions than a team can handle manually: that is the problem one company says every brand on its platform faces. Its reported solution is Claude, which it credits with converting performance data and consumer preferences into revenue-driving insights, campaigns and personalization. The claim comes from Klaviyo, in a testimonial that Anthropic published in its article on building commerce agents with Claude.